A participant's user ID, such as their email address, is detached from their interview responses whenever Anthropic's product and research teams review those responses directly. This de-identification applies for the duration of the review. It is the handling Anthropic describes for sessions completed in December 2025 with Anthropic Interviewer, the research survey tool on Claude Free, Pro and Max. Someone who took part that month can expect these teams to see the answers de-identified from the user ID.